**Q: I exported my access token for the Usage and Cost Analytics API, but the `ant` CLI seems to keep using my old API key. What am I missing?**

Check whether `ANTHROPIC_API_KEY` is still set. When it is present alongside `ANTHROPIC_AUTH_TOKEN`, both Anthropic's SDK and the `ant` CLI choose the key. To authenticate to the Usage and Cost Analytics API (beta) with an access token, put the token in `ANTHROPIC_AUTH_TOKEN` and remove the key variable:

```bash
export ANTHROPIC_AUTH_TOKEN="<your access token>"
unset ANTHROPIC_API_KEY
```

For direct HTTP requests, the switch happens in the headers. Drop `x-api-key` and send the token as a bearer credential:

```text
authorization: Bearer <your access token>
```